**Picking the right action to end agent work on Google Cloud**

To end unwanted agent activity, first decide whether it is a recurring job or a session in progress. Recurring runs come from a scheduled deployment, a beta feature, and they end once that deployment is paused, updated or archived. Work happening right now belongs to a session, which responds to an event rather than to those three actions: the event is `user.interrupt`. Both rules apply to Claude Managed Agents when it is used through Claude Models on Google Cloud (Anthropic managed), where Google Cloud handles access and billing and Anthropic runs the API.